A mixed setup is allowed on Claude Platform: one workspace retains data for 30 days under your key while the others stay on legacy zero data retention (Legacy ZDR). The keyed workspace moves to Standard data retention and loses the option of turning retention off once the key is in place. The remaining workspaces are unchanged. This is how a Legacy ZDR organization uses customer-managed encryption keys (CMEK).